**How to Call and Check a Hybrid-Search `Retriever` in Python**

These steps apply to the `Retriever` class from Claude Academy's "Claude with Amazon Bedrock" course, which merges vector search and BM25 search using Reciprocal Rank Fusion (RRF), a method that scores chunks by their ranks in each index.

**1. Learn the signature.**

```python
def search(self, query_text, k=1, k_rrf=60):
```

The method fetches results from all indexes, follows each document's rank with `enumerate`, applies the RRF formula, and returns one merged, sorted list.

**2. Pass valid inputs.** The notebook version raises errors when it gets no indexes, query text that is not a string, a `k` of zero or below, or a `k_rrf` below zero.

**3. Verify the arithmetic on a small case.** Use an RRF constant of 1. Let the vector order be Section 2, Section 7, Section 6, and the BM25 order be Section 6, Section 2, Section 7, with ranks counted from 1. Section 2 should score 1.0/(1+1) + 1.0/(1+2) = 0.833, Section 6 should score 1.0/(1+3) + 1.0/(1+1) = 0.75, and Section 7 should score 1.0/(1+2) + 1.0/(1+3) = 0.583, finishing in that order.

**4. Run a realistic query.** The course tests "what happened with INC-2023-Q4-011?". Pure vector search gave unexpected results for it. Hybrid search did significantly better than either method alone, ranking the cybersecurity incident report (Section 10, about 0.0325) ahead of related software engineering content (Section 2, about 0.0320).

**5. Extend when needed.** Another embedding model, a specialized domain search or some other retrieval technique can be added, provided that it implements the same `add_document()` and `search()` methods.